`BetaClaudeTagSettingSources`, the beta Claude Tag API object that records which settings level each value in `settings` comes from, has no null members when `include_inherited=true` is used. A value that no settings level sets is then given `default` as its source. This differs from the behavior without `include_inherited`, where a setting that the Slack channel or workspace does not store has null, or an empty list for `instructions`.